Building a voice assistant with low latency, meaning a short delay before it answers, is the goal of one guide in Anthropic's anthropics/claude-cookbooks repository. That guide combines ElevenLabs' speech processing with responses from Claude and progressively optimizes the result for real-time performance. It is titled ElevenLabs <> Claude Cookbooks and is found in the directory `third_party/ElevenLabs`.